The Zoom classic OAuth scope `user:write` reaches beyond core user records. In the Zoom plugin's classic scopes reference (anthropics/knowledge-work-plugins), its list includes Add assistants, Delete a user assistant and Delete user assistants, along with Delete a scheduler and Delete user schedulers. It also includes Upload a user's profile picture, Delete a user's profile picture, Upload Virtual Background files and Delete Virtual Background files.